To save money, a startup building a coding agent for WordPress-style plugin work turned the model's thoroughness setting to its lowest value. Now the team wonders which value a product that writes and debugs code ought to use on Claude Sonnet 5.

That setting is the effort parameter, which trades intelligence against token spend. For coding products on Claude Sonnet 5, the advised levels are `xhigh` or `high`, as part of maximizing both performance and token efficiency. `high` is the default and balances token usage and intelligence for most use cases. `xhigh` is recommended for the hardest coding and agentic use cases. `low` is reserved for short, scoped tasks and latency-sensitive workloads that are not intelligence-sensitive.

The startup should return to `high` and raise effort to `xhigh` for its toughest jobs. The advice comes paired with two product changes: autonomous features such as an auto mode, and fewer required human interactions.